The plugin-settings skill (plugin-dev plugin, anthropics/claude-plugins-official) advises validating the values a Claude Code plugin reads from its settings file. Its example takes `max_value` from `FRONTMATTER`, the file's YAML frontmatter, and checks that it matches `^[0-9]+$` and lies between 1 and 100. An invalid value produces a warning on stderr and is replaced by a default of 10.

```bash
MAX=$(echo "$FRONTMATTER" | grep '^max_value:' | sed 's/max_value: *//')

# Validate numeric range
if ! [[ "$MAX" =~ ^[0-9]+$ ]] || [[ $MAX -lt 1 ]] || [[ $MAX -gt 100 ]]; then
  echo "⚠️  Invalid max_value in settings (must be 1-100)" >&2
  MAX=10  # Use default
fi
```